Shoppers on an electronics site like to open several products in new tabs to compare them, and the site's engineer wants a support session to carry on when they do. The Zoom Cobrowse SDK offers multi-tab session persistence, which keeps the session going when the customer opens new tabs. The zoom-cobrowse-sdk skill in the partner-built Zoom plugin (anthropics/knowledge-work-plugins) configures it through the `multiTabSessionPersistence` setting:

```javascript
const settings = {
  multiTabSessionPersistence: {
    enable: true,
    stateCookieKey: '$$ZCB_SESSION$$'  // Cookie key (base64 encoded)
  }
};
```

Setting `enable: true` switches the feature on. `stateCookieKey` is the cookie key (base64 encoded), and the skill's example uses `'$$ZCB_SESSION$$'`. The engineer includes this block in the `settings` object handed to `ZoomCobrowseSDK.init(settings, callback)` on the customer page.